An in-house employment lawyer finishes an interview with a warehouse supervisor and has two pages of typed notes to add to an open inquiry, while three other inquiries are also running. The internal-investigation skill in the employment-legal plugin of Anthropic's claude-for-legal GitHub repository handles this through Mode 2, "Add data." She can start it in three ways: run `/employment-legal:investigation-add`, say "add to the [matter] investigation," or simply paste the notes or documents.

Because several investigation folders exist, the skill tells Claude to ask which matter the notes belong to; with only one folder, it would proceed. If the kind of material is not clear from context, Claude asks whether it is interview notes (and whose interview), a document batch such as emails, records or files, attorney notes or observations, or an Upjohn warning confirmation.